A first-year in law school has noticed that when a study tool simply tells him the holding, he forgets it by exam time. He wants something that questions him the way a professor would and makes him work the problem out.

The Law Student plugin for Claude takes that approach. Anthropic describes it as "Socratic drilling that won't give you the answer, because the point is learning." Socratic drilling means practice through questions, and withholding the answer is deliberate. The plugin covers case briefing, outlining, IRAC grading (IRAC is the issue, rule, application, conclusion format for legal analysis), and bar prep with jurisdiction distinctions. He could use it for briefing and outlining now and for bar preparation later. It is one of the plugins in Anthropic's Claude for the legal industry guide and can run in Claude Cowork and the Microsoft 365 add-ins.